Chrome integration can be off by default in Claude Code in two ways, and only one of them silences the setup offer. With nothing configured, interactive CLI sessions start without Chrome while Claude Code remains free to offer setup. To end those offers, write an explicit `false` for `claudeInChromeDefaultEnabled` in `~/.claude.json`. That value doesn't lock Chrome out, as the flag still enables it for a single interactive session:

```bash
claude --chrome
```